**Q: I've run paid campaigns for years and I'm tired of theories about what "the algorithm" wants. My understanding is that the bid skill in OpenAI Ads Optimizer avoids that kind of speculation. True?**

True, by Automations.app's own description. The `bid-strategy-diagnostics` skill in OpenAI Ads Optimizer by Automations.app, a Claude marketplace plugin for OpenAI ChatGPT Ads, assesses delivery and bid warnings "using confirmed campaign settings instead of guessing algorithm behavior." When a delivery warning or a bid warning appears, the basis for the assessment is the set of campaign settings that have been confirmed. Keep in mind that the plugin is an independent educational product and is not affiliated with or endorsed by OpenAI.